**Can I write the first few words of Claude's answer myself? I heard that works on every model.**

The technique exists, but not on every model. It is called prefill: in the beta Claude Messages API, you end `messages` with an `assistant` turn, and the response `content` continues directly from it, which constrains the output.

```json
[
  {"role": "user", "content": "What's the Greek name for Sun? (A) Sol (B) Helios (C) Sun"},
  {"role": "assistant", "content": "The best answer is ("}
]
```

The response `content` might then be:

```json
[{"type": "text", "text": "B)"}]
```

Only models that support prefill accept this. On the others, a request ending with a partial `assistant` response returns a 400 error.